**Turning off up-front thinking on Claude Sonnet 5.5**

*On Claude Sonnet 5 I set the thinking type to `"disabled"`. Can I carry that over unchanged to 5.5?*

Change it. This is one of the ways that code written for Claude Sonnet 5 can break on Claude Sonnet 5.5 (`claude-sonnet-5-5`). To turn off up-front thinking on the newer model, send the `between_tools` type in place of `"disabled"`:

```
thinking: {"type": "between_tools"}
```

One condition applies: use it at `high` effort or below, so check the effort level your requests set while you're editing them. Since October 15, 2026, the Models API also reports whether a model accepts this setting, in `capabilities.thinking.types.between_tools`.